The MCP Infrastructure Working Group (Infrastructure WG) cannot widen its scope on its own authority: in the Model Context Protocol project, expanding the group's scope requires Core Maintainer approval. Approval of Infrastructure WG Members rests with Infrastructure WG Member sponsors. Access is managed in the GitHub repository `modelcontextprotocol/access`, found at https://github.com/modelcontextprotocol/access.